A game studio is a customer of a player support platform built on Claude. Its DevOps engineer found a CloudFormation template in Anthropic's documentation, followed the deploy command in its header, and created the Amazon S3 setup. Now **Test setup** fails, and the platform's developer spots `o-xxxxxxxxxx` in the file.

That string explains the failure. The documentation copies of the Enterprise Frontier Safeguards (EFS) CloudFormation template and Terraform file show `o-xxxxxxxxxx` in place of Anthropic's AWS organization ID, and a setup made from them fails **Test setup**. Both files' headers describe how to deploy, but the copies shouldn't be deployed. A trust policy shouldn't be copied from them either.

The file the studio should run comes from the Claude Console, in the Create in AWS step of the **Connect storage** dialog box. Its commands already include the platform's organization ID and the studio's user profile ID.